Threshold compaction (beta) has the Claude API summarize older context when input tokens reach a trigger, and it depends on model support. On a message thread, a request with the `compact_20260112` edit returns a 400 error if the model is Claude Opus 4.5, Claude Sonnet 4.5, or Claude Haiku 4.5, because those three don't support it. Pick a supported model for the thread, for example `claude-opus-5-6`, `claude-sonnet-5-6`, or `claude-opus-4-6`.